The speed-to-lead skill in Anthropic's Small Business plugin has a set procedure for the case where no lead qualification criteria exist yet. It tells Claude not to open with a questionnaire. Claude is to derive a draft from evidence, namely closed-won deals in HubSpot and paying customers in QuickBooks, show that draft to the business owner, and ask for a single correction pass. The skill sums up the setup as "One question, one answer, done."